**Pilot went well. What's next for scaling Claude across a nonprofit?**

Next comes Acceleration, the third phase of a Claude for nonprofits rollout, which covers scaling and integration. Build a weekly use case spotlight schedule. Track activity metrics, both in your usage analytics dashboard and with surveys. In admin settings, enable the connectors and capabilities that are appropriate for your organization. Share success stories internally, and do it on a regular basis. The key resources for this phase are the use case library, the MCP connector directory, and the instructions for viewing usage analytics on Team and Enterprise plans.